A review of a few hundred documents against a defined column schema does not have to go to an outside bulk-review tool. When the user's environment can handle it, `/corporate-legal:tabular-review` is described as quicker to set up, free of per-document cost, and able to keep the work product local. Luminance or Kira become the right choice if the corpus is genuinely too large, if a license and workflow already exist on the team, or if the matter needs a validated provenance chain. This try-tabular-first instruction comes from the `ai-tool-handoff` skill in the corporate-legal plugin of Anthropic's `claude-for-legal` repository.